Asha is building an internal agent that only sorts support tickets. She asks Claude Code for a Managed Agents example to begin from, and she notices that it differs from one she saved months ago: the web tools are switched off, and the permission policy is set to `auto`.

That difference traces to the `claude-api` skill in Claude Code. Version 2.1.290, dated October 5, 2026, changed the skill's Managed Agents examples in two respects. They began turning off the web tools unless the agent needs them, and they began using the `auto` permission policy.

Asha's ticket sorter has no use for the web, so an example without web tools matches her case and she can keep it as it is. The examples turn those tools off only when an agent does not need them; an agent that researches online is a case where they are needed.